**Approval prompts, denials, or billed classifier requests in auto mode**

A Claude Code session running in auto mode on a self-hosted runner can pause for approval, see its actions denied, or fall back to classifier requests, which are billed on some accounts. Self-hosted environments (public beta for Team and Enterprise plans) run cloud sessions on runners in your own network. All three outcomes can occur when one thing fails to reach the session: auto mode's server-side classifier review.